After a month of running a meal-kit support assistant written in PHP, Priya realized that her code had defined the same Claude helper hundreds of times, once for each customer conversation. Every copy had an identical model and prompt.

Claude Managed Agents makes that repetition unnecessary, because agents are persistent. An agent is the object that holds the model, system prompt and tools, and it is created once and then referenced by ID. Priya should call `$client->beta->agents->create` a single time, save the ID that it returns, and pass that ID to every later session:

```php
// $agentId was stored when the agent was created
$session = $client->beta->sessions->create(
    agent: $agentId,
    environmentID: $environmentId,
    title: 'Missing ingredient report',
);
```

Each new conversation then gets its own session, and all of those sessions point at the one stored agent.